A small comics publisher is taking preorders for an anthology on Big Cartel. Readers abroad write to ask whether the shop ships to them, when the book will be sent, and what happens if they want to return it. The publisher worries that unanswered doubts are costing orders.

In the Claude marketplace, the BigCartel Sales & CRO Skills - Automations.app plugin includes `improve-big-cartel-shipping-and-trust`, a skill meant for this kind of lost order. It aims to reduce failed Big Cartel sales that come from unclear information in six areas: shipping regions, dispatch, taxes, returns, preorder delivery and trust signals. The readers' three questions map onto that list. Whether the shop ships abroad is a matter of shipping regions, the sending date concerns dispatch and preorder delivery, and the last question concerns returns.